LMTY Skills is a plugin in the Claude marketplace, where its listing address carries the name `competitive-skills-by-lmty`. The listing describes it as a set of "AI skills for company and market research." Those skills cover research on companies, tracking of market and competitor movements, preparation for competitive deals, and a view of public commentary about the user.